# Worked example: a release that stops on "invalid audience"

Priya maintains an MCP server and publishes it to the MCP Registry, which is in preview, through a GitHub Actions workflow. Her workflow fires on tags matching `v*`, so she starts a release by tagging the commit and pushing the tag:

```bash
git tag v1.0.0
git push origin v1.0.0
```

The push launches the job, but the run fails and the log contains the words "invalid audience".

Her first instinct is to check her credentials. That error, however, has a specific meaning: the `mcp-publisher` command-line tool used by the job is too old for the registry deployment it is talking to. The remedy is a newer binary.

Priya opens the workflow file and finds where the binary comes from. The download address is built from a variable named `MCP_PUBLISHER_VERSION`, set in the job's `env` block:

```bash
base_url="https://github.com/modelcontextprotocol/registry/releases/download/${MCP_PUBLISHER_VERSION}"
```

The same variable appears in the `--certificate-identity` value of the `cosign verify-blob` command, which checks the archive's Sigstore bundle before extraction. One edit therefore updates both the download and the verification.

She sets `MCP_PUBLISHER_VERSION` to the tag of a compatible release and reruns the workflow. A colleague suggests pointing the download at `releases/latest` so the problem never returns. Priya keeps the pin, because that URL is mutable and upgrades are meant to be made deliberately, by naming the intended release tag.